In a beekeeping advice app, five different functions call Claude, and each repeats the model name, token limit and instructions next to the user's question. The developer wants those settings written once per conversation.

The Anthropic SDK's helper for message threads (a Messages API beta that keeps a conversation on the server for a short time) works this way. Settings such as `model`, `max_tokens`, `system` and `cache_control` go in when the helper is created, and each turn supplies just the new message. On continue requests the helper drops `system` and `tools` by itself, which matters because sending either there returns a 400. In TypeScript it needs `@anthropic-ai/sdk` 1.2.0 or later.

```typescript
import Anthropic from "@anthropic-ai/sdk";

const client = new Anthropic();
const thread = client.beta.messages.thread({
  model: "claude-opus-5-6",
  max_tokens: 16000,
  cache_control: { type: "ephemeral" },
  system: "You advise hobby beekeepers.",
});

await thread.send({ role: "user", content: "My hive looks crowded." });
await thread.send({ role: "user", content: "Should I add a second box?" });
```